**Q: I'd like to add a behavior to the Anthropic TypeScript SDK that applies to several kinds of message calls. Should I write a new variant of each method?**

The CLAUDE.md of anthropic-sdk-typescript says to avoid that. Cross-cutting behavior, meaning behavior that several methods should share, goes in middleware or request options and not in `xWithY` method variants. Placed there, it reaches `create`, `stream` and `toolRunner` alike.

If the work takes the form of a helper that makes requests, two more conventions apply. The helper accepts `requestOptions`, and it tags its requests with `helperHeader(...)`, which comes from `src/internal/stainless-helper-header.ts`.